**How to print Anthropic Java SDK spans to the console**

OpenTelemetry tracing records work as spans, and a tracer provider is the object that creates spans and hands them to an exporter. For a first look at what the Anthropic Java SDK emits when it calls the Claude API, an exporter that writes to the console is enough.

1. Build an `SdkTracerProvider` with a `SimpleSpanProcessor` wrapped around a `LoggingSpanExporter`. This combination prints each span.
2. Register the provider globally through `OpenTelemetrySdk.builder()`, ending with `buildAndRegisterGlobal()`.
3. Add a propagator in the same builder chain. OpenTelemetry for Java registers none when it is assembled in code, so the W3C trace context propagator is supplied explicitly.
4. Create the client with `AnthropicOkHttpClient.fromEnv()` and make your calls.
5. Close the provider when the calls are finished.

```java
var tracerProvider = SdkTracerProvider.builder()
    .addSpanProcessor(SimpleSpanProcessor.create(LoggingSpanExporter.create()))
    .build();
OpenTelemetrySdk.builder()
    .setTracerProvider(tracerProvider)
    .setPropagators(ContextPropagators.create(W3CTraceContextPropagator.getInstance()))
    .buildAndRegisterGlobal();

var client = AnthropicOkHttpClient.fromEnv();
// ... make calls ...
tracerProvider.close();
```

Order matters in this program. The rule is that the tracer provider has to be registered before the first call that you want traced, and the code satisfies it by finishing registration before the client even exists. If your application sends a request to Claude during startup and you want a span for it, move the registration block above that request.